Explicit confirmation from the user comes before any styling in the workflow that Anthropic wrote for theming decks and other artifacts. Claude is told to show `theme-showcase.pdf` for viewing only, leaving it unmodified, so that the user can see every available theme. It then asks which one to use, waits for the confirmed selection, and applies that theme's colors and fonts. These four usage steps come from theme-factory, a skill in the GitHub repository anthropics/skills.